Aisha maintains a warehouse and keeps answering the same questions about one table: what a row stands for, how fresh it is, and what it joins to. The example `references/orders.md` generated by the `data-context-extractor` skill, in the `data` plugin of Anthropic's repository anthropics/knowledge-work-plugins, shows how to record this. For the fictional ShopCo, the table entry opens:

```markdown
### FCT_ORDERS
**Location**: `SHOPCO_DW.CORE.FCT_ORDERS`
**Description**: Fact table of all orders. One row per order.
**Primary Key**: `order_id`
**Update Frequency**: Hourly (15 min lag)
**Partitioned By**: `order_date`
```

The description states the grain, meaning what one row represents. A table with the columns Column, Type, Description and Notes follows, noting for instance that `customer_id` is NULL for guest checkout. Relationships come next: it joins to `DIM_CUSTOMERS` on `customer_id` and is parent of `FCT_ORDER_ITEMS` via `order_id`. Sample queries close the file.